**Briefing: the Weekly Metrics Check and the dashboard hierarchy**

*For product managers using the metrics-review skill in Anthropic's product-management plugin.*

**The meeting.** The skill's Weekly Metrics Check takes 15-30 minutes and is attended by the product manager and maybe the engineering lead. It exists to catch issues quickly, monitor experiments and stay in touch with product health.

**The agenda.** Five items are reviewed: the North Star metric's current value and week-over-week change, notable movements in key L1 metrics, the results and statistical significance of active experiments, unexpected spikes or drops, and anything that triggered a monitoring alert. The North Star sits at the top of the skill's metrics hierarchy, L1 metrics are the health indicators below it, and L2 metrics are diagnostics for investigating L1 changes.

**The dashboard.** The skill's dashboard principles use the same hierarchy. The North Star appears at the top, L1 metrics follow, and L2 metrics are reached by drilling down. A good dashboard, the skill says, answers "How is the product doing?" at a glance, and its design starts from the question and the decisions it supports, not from the data.

**Reading the colors.** The skill recommends color to indicate health at a glance:

| Color | Meaning |
|---|---|
| Green | On track or improving |
| Yellow | Needs attention or flat |
| Red | Off track or declining |

**The action.** If something looks off in the weekly check, the skill says to investigate. Otherwise the attendees note it and move on.